**Q: Last I checked, thread webhooks from Claude Managed Agents gave no clue which thread they came from. Has that been fixed?**

A: Yes, on June 9, 2026. From that date the `session.thread_*` webhook events, meaning the family of event types whose names begin with `session.thread_`, included a `session_thread_id` field. Its value identified the multiagent thread that triggered the event.

If your handler was written before that date, update it to read `session_thread_id` from each `session.thread_*` event and use the value to attribute the event to the right thread, for example when you log activity per thread.